A team that wants an agent working on its open GitHub pull requests can use PR Steward. The GitHub identity behind that work depends on the platform. Normally it is the Claude GitHub App, found at https://github.com/apps/claude, while an organization on GitHub Enterprise Server sees the app that it created itself. The work on each pull request happens in a cloud session.